**Q: I added `output_config.format` to my Claude API request, so my tool arguments are schema-checked too, right?**

That's a different switch. The Claude API has two schema features, and each targets its own kind of output.

Structured outputs, configured through `output_config.format`, gets you a response that follows a JSON schema. That JSON can be missing or incomplete whenever `stop_reason` is something other than `end_turn`.

Strict tool use covers the arguments of tool calls. You enable it by putting `"strict": true` in a tool's definition, and each completed call to that tool then matches its `input_schema`, the JSON Schema that declares the tool's parameters.

So for the shape of the answer, set `output_config.format`. For the shape of what gets passed to your function, set `strict` on the tool.